Audio, LFOs, animation and data-driven control in a TouchDesigner project can be set up with chains of the elements that TouchDesigner calls CHOPs. When the job is to create CHOPs, or to have CHOPs drive parameters, the TouchDesigner plugin in the Claude plugin marketplace offers a dedicated skill for building those chains. It is one of the plugin's six skills and is named `td-chop-family`.